HTTP 429 with error type `rate_limit_error` does not always signal a rate limit on the Claude API. The same status and type are returned while usage is paused because the organization reached its tier's monthly spend cap. The body then includes:

```json
{
  "type": "error",
  "error": {
    "type": "rate_limit_error"
  }
}
```

This excerpt omits the other fields. The spend cap response carries no `retry-after` header, and retrying fails until access resumes, which is also true of the SDK's automatic retries.